Letting customers join Zoom meetings from an in-app schedule on iOS or Android splits the work between server and client. On the server side, the backend supplies a Meeting SDK JWT (JSON Web Token) that is short-lived. On the device, a `joinMeeting` call carries the meeting number and, where the meeting requires it, the passcode. The partner-built Zoom plugin in the knowledge-work-plugins repository describes this React Native Meeting SDK pattern as the "Mobile attendee app (customer-facing)" scenario.